**Q: Our legal team built several skills in Claude. Is there somewhere I can see which ones they use and what each run costs?**

Yes, the Skills view in Claude Enterprise Analytics. A skill represents a repeatable workflow, such as reviewing a contract, and this view lists every skill in your organization with three figures: users, cost per use and total uses.

To narrow it to the legal team, filter by group. You can also filter by product surface if you care about where the skills are being run. For sorting or further calculation outside the product, export the skills table to CSV from the same view.